**Q: An MCP server I'm connecting to returns a 401, but there's no metadata link in the header. Is the server broken, or should my client look somewhere?**

A: It isn't necessarily broken. A Model Context Protocol (MCP) server that uses authorization over HTTP must do one of two things: include the `resource_metadata` pointer in its `WWW-Authenticate` header, or serve its Protected Resource Metadata document (RFC 9728, listing the authorization servers it trusts) at a well-known URI. It can do both.

When the pointer is missing, the client first tries `/.well-known/oauth-protected-resource` followed by the MCP endpoint's path, then the same URL without the path. For an endpoint at `https://your-server.com/mcp`, the order is:

```text
https://your-server.com/.well-known/oauth-protected-resource/mcp
https://your-server.com/.well-known/oauth-protected-resource
```